After her game studio's launch weekend, Camille wants to see how many tokens its Claude-powered characters consumed over those two days. She already has an Admin API key from the Claude Console but doesn't know how to ask for a specific period.

The Messages Usage API, part of the Claude Usage & Cost Admin API, answers this. It is reached with a GET request to `usage_report/messages` under `https://api.anthropic.com/v1/organizations`. Four query parameters describe the request: `starting_at`, `ending_at`, `bucket_width` (the interval over which usage is aggregated, for example `"1d"`) and `limit`. Timestamps are in UTC and formatted as `%Y-%m-%dT%H:%M:%SZ`. On Monday, Camille builds the parameters in Python:

```python
from datetime import datetime, time, timedelta

end_time = datetime.combine(datetime.utcnow(), time.min)
start_time = end_time - timedelta(days=2)

params = {
    "starting_at": start_time.strftime("%Y-%m-%dT%H:%M:%SZ"),
    "ending_at": end_time.strftime("%Y-%m-%dT%H:%M:%SZ"),
    "bucket_width": "1d",
    "limit": 2,
}
```